This response from the Claude Tag API, a beta for Claude Enterprise organizations only, confirms that an allow or block rule for hosts has been removed from a Bundle:

```json
{
  "type": "bundle_domain_deleted",
  "bundle_domain_id": "apr_01Tk7mWb4XcQ9dF2yLs8Vn3e"
}
```

The `bundle_domain_id` value is the ID of the domain entry that was removed. In Python, the response comes from the `delete` method on a Bundle's domains:

```python
client = anthropic.Anthropic()

deleted = client.beta.organization.claude_tag.bundles.domains.delete(
    "apr_01Tk7mWb4XcQ9dF2yLs8Vn3e",
    bundle_id="capp_011CZkZjLP1cWxj5EtMmdgbq",
)
```